A graph theorist compares two write-ups from the same tool. One contains several fully proved special cases, and the other has none, so he looks for the rule.

The DRAFT BRIEF of the `siege` skill (math-proof plugin, Claude Code) has a {PARTIALS} placeholder. It is empty in the SHORT tail of post-round steps, and whenever the final round R is below ESC_ROUND, the round where escalation can begin. In the FULL tail with R ≥ ESC_ROUND, where the newest [GOAL] line is not certified, it adds a requirement. `proof.md` must write out in full, with proofs, every PROVED result that settles a natural special case, gives an exact reformulation or reduction of the goal (stated as a theorem), or identifies the goal or its open core with a named known statement. The most general comes first, and all precede the statement of what remains open.